Cyber Verification Program requests are one of the stated gaps in a data retention exemption obtained through Anthropic's Enterprise Frontier Safeguards (EFS, beta) application. That exemption lets an organization that already has Legacy zero data retention use supported Covered Models, the Claude models that require data retention, under it. When the exemption comes from the EFS application, requests under the Cyber Verification Program are left out. EFS itself can still be combined with the Cyber Verification Program.